# Reaching the First Test Run: Two Shapes of Managed Agent Compared

Claude Managed Agents can be started by application code (conversational and Outcome shapes) or by a deployment, which fires on a schedule. The route to a first verified run differs.

**Started by code.** Load the agent and environment IDs from config or env, then call, in Python and without the client prefix:

```python
sessions.create(agent=AGENT_ID, environment_id=ENV_ID,
                async_tools={"type": "enabled"},
                resources=[...], vault_ids=[...])
```

Watch it at `https://platform.claude.com/workspaces/default/agents/sessions/{session.id}`, substituting the workspace slug for `default`. The stream must be open before the kickoff goes out. Where MCP servers, credentials or locked-down hosts are involved, precede the kickoff with a smoke test: one low-cost turn asking the agent to confirm it can reach the service and list 1-2 items without starting the task. Verify the answer. Self-contained jobs need no probe.

**Started by a schedule.** The deployment belongs to setup, and there are two ways to create it.

- With `ant apply`: add `deployments/<name>.md` to the command that applies the agent and environment files, which it names by path. `schedule`, `async_tools` and other create fields go in frontmatter. The body becomes a `user.message` kickoff; an Outcome kickoff instead uses frontmatter `initial_events` and an empty body, never both.
- With the SDK: `deployments.create()` with `schedule`, `initial_events` and `async_tools`, once agent and environment IDs exist. Deployments are newer than the rest of the product, so test `hasattr(client.beta, "deployments")` or `ant beta:deployments --help` first, and fall back to `POST /v1/deployments` with the `managed-agents-2026-04-01` beta header.

No session loop follows, as there is nothing to kick off per run. `POST /v1/deployments/{id}/run` fires a run immediately and is the smoke test. The latest `deployment_runs` entry gives a `session_id`, which leads to the Console URL and `files.list(scope_id=session_id)`. Code that answers paused tool calls completes the runtime.